An agency's Slack administrator, Priya, has one channel with a freelance illustrator invited as a guest and another shared with a client company. She wants Claude to answer in both and to reach the agency's asset gateway from them.

Claude Tag handles this in two steps. The **How should Claude work in channels with guests** setting decides whether Claude answers in a channel that includes a Slack guest, or in a Slack Connect channel, meaning one shared with another company.

The gateway is a federated connection under Federated agent access, and it reaches a channel through the bundle that holds it. Priya must attach that bundle without limiting it to certain kinds of channel. Where she attaches it depends on whether the channel is under **Channel only** or **Full access**, in Slack Connect, or shared across Enterprise Grid workspaces. Claude can then use the connection for anyone it answers there.